**Giving a managed agent a file I uploaded**

So I uploaded a CSV with the Files API and kept the returned metadata in a variable called `meta`. How does a Claude Managed Agents session get at that file? C# SDK, if it matters.

**Answer:** Mount it as a resource when you create the session. Add a `BetaManagedAgentsFileResourceParams` carrying the file's ID to the `Resources` list of `client.Beta.Sessions.Create`:

```csharp
var session = await client.Beta.Sessions.Create(new()
{
    Agent = agent.ID,
    EnvironmentID = environment.ID,
    Resources = [new BetaManagedAgentsFileResourceParams { FileID = meta.ID }],
});
```

`meta.ID` is the ID of the uploaded file, so the upload comes first and the session second. `agent` and `environment` are the ones you already created for Managed Agents, which is a beta feature whose C# methods add the beta header themselves.